Fetching is a separate job from converting. The beta Model Context Protocol (MCP) helpers in the Anthropic TypeScript SDK translate MCP data into Claude API types, but the prompts, tools and resources are first retrieved with `getPrompt()`, `listTools()` and `readResource()`. Those methods belong to the MCP `Client` class in `@modelcontextprotocol/sdk`, which is given a name and version and then connected to a transport such as `StdioClientTransport`.

```typescript
import { Client } from "@modelcontextprotocol/sdk/client/index.js";
import { StdioClientTransport } from "@modelcontextprotocol/sdk/client/stdio.js";

const mcpClient = new Client({ name: "my-client", version: "1.0.0" });
const transport = new StdioClientTransport({ command: "mcp-server", args: [] });
await mcpClient.connect(transport);
const { tools } = await mcpClient.listTools();
```